**Capturing traffic from Claude for Outlook, signed in with a Claude account. Which endpoints should I expect for login and for Graph?**

For the Claude account sign-in, expect requests from the add-in frame to two endpoints: `claude.ai/v1/oauth/device_authorization` and `claude.ai/v1/oauth/token`. You should find no request to `pivot.claude.ai/auth/callback`, since this sign-in uses the device authorization grant and has no redirect.

For Microsoft Graph, the calls go directly to `graph.microsoft.com`. They carry a bearer token that `login.microsoftonline.com` issued, and the capture should show that this token never passed through an Anthropic domain. A test machine is the place to run this check.